Six months is the span over which Anthropic calculates how many people in the European Union, on average, are active recipients of its online services each month. The DSA term for this measure is "monthly active recipients". Anthropic makes information about the average public in the Claude Help Center, and it does so in accordance with its obligations under Article 24(2) of the DSA.